The reliable knowledge cutoff of Claude Mythos 5.1 is June 2026. This term means the date through which a model's knowledge is most extensive and reliable. Claude Mythos 5.1 also has a separately listed training data cutoff, and that date is June 2026 as well, so the two cutoffs fall in the same month for this model.